A developer building a desktop assistant wants to send a slow request to a Model Context Protocol (MCP) server, move on, and come back for the answer. She wonders whether that requires a special new kind of tool.

Tasks were designed for this pattern. As proposed in SEP-1686 (created on 2025-10-20), the task primitive augments other requests, with tool calls as one example, to enable "call-now, fetch-later" execution across all requests. An associated task ID is used to query state and results, up to a server-defined duration after completion. The pattern is available only with servers that support the primitive, so her assistant cannot assume it everywhere. Tasks shipped as an experimental feature in the `2025-11-25` specification, and the draft specification moves them into the `io.modelcontextprotocol/tasks` extension (SEP-2663), so she should build against the current specification.